Debugging why an agent changed course after a consultation can be harder than expected in Claude Managed Agents (beta) if the plan was to read the guidance it received. With the default advisor choice, the agent gets the advice server-side, but the client is shown only this placeholder:

```json
[{"type": "redacted"}]
```

An advisor model that behaves this way is called a redacted advisor, and Claude Opus 5.6 (`claude-opus-5-6`), the default pick for the `advisor` member of `multiagent`, is one.